"Prompt evaluations" is a module of "Claude with Amazon Bedrock", a course on Claude Academy. It presents a typical eval workflow, where "eval" is short for evaluation, and then has lessons on generating test datasets and running the eval. Two grading approaches each get a lesson of their own: model based grading and code based grading. The module comes directly before Prompt engineering in the course outline.